Someone at a podcast hosting company re-runs a setup job without knowing whether the first run finished. The job stores a secret that lets Claude call the episode analytics service, and the second run ends with a conflict:

```text
another credential of the bundle has the same allowed_hosts and path_prefixes
```

The job adds a credential to a Bundle, the set of instructions, repositories, plugins, credentials and domain entries managed through the Claude Tag API (beta, Claude Enterprise organizations only). The message belongs to `credential_already_exists`, status `409`: the Bundle already has a credential with those hosts and path prefixes.

When the add request was a resend, the credential in the way is usually the one that the first run created, and nothing else needs doing. The job can take its ID from `error.details.credential_id`. A conflict that didn't follow a resend calls for reading that credential before changing it.